"Renewal resets to list price" is a misleading quote when the contract actually says "Except as expressly provided in the Order Form, renewal of promotional or one-time priced subscriptions resets to list price." The shorter version loses the condition and so misstates the term's effect. To prevent this, clauses quoted in a business-facing contract summary must be given as the full conditional sentence. The rule and its example belong to stakeholder-summary, a skill in the commercial-legal plugin of Anthropic's claude-for-legal GitHub repository.